# The Four Distribution Controls for Skills in Claude Enterprise

A skill is a folder of instructions, scripts, and resources that Claude loads when a task calls for it. A plugin bundles skills with other components, such as connectors and sub-agents. In Claude Enterprise, four separate controls govern how a skill spreads, and together they form the organization's customization posture.

**Owner provisioning.** An Owner uploads a skill, and it appears in every member's skills list already enabled. Each member can toggle it off for themselves. Adding or removing provisioned skills is limited to Owners and anyone whose role has Libraries set to "Can manage".

**Skill sharing.** A member passes a skill, or a plugin they made, directly to specific colleagues. Recipients can use it but cannot edit it. This control is on by default unless the organization has set a skills preference.

**Share with groups.** This control widens the audience from named colleagues to an entire group. It is off by default, and the receiving group must have "Share resources with this group" turned on.

**Publishing.** Members submit a skill or plugin to the organization library, where it can reach the whole organization. The setting takes one of three values: "Off", "Requires review", or "Open". When nobody in the organization has chosen a value, a default applies. That default is not the same for every organization, so an admin should check which one is in place.

Because the controls are separate, an organization can combine them. Leaving Skill sharing on while setting Publishing to "Requires review", for example, lets colleagues exchange skills directly while library submissions wait for approval.